Data in Google Analytics 4 and Search Console can be read from Claude by a plugin whose main purpose is advertising, according to that plugin's Claude marketplace listing. The listing presents this read access as an addition to campaign tasks like keyword research, metric tracking and conversion tracking audits. The plugin in question is the Adspirer Advertising Agent.